**Q: We buy everything through AWS, and another team here uses Google Cloud. Can either of us get Claude Managed Agents, or is it only on Anthropic's own API?**

Both teams have options. Beyond the Claude API, Claude Managed Agents, Anthropic's pre-built agent harness, is offered on Amazon Bedrock, Claude Platform on AWS, and Claude Models on Google Cloud (Anthropic managed). It is in beta on each of those platforms, as it is on the Claude API.

Don't assume identical behavior everywhere, though. Some features and some session behavior on those three platforms differ from the Claude API, so check the differences for your platform before you reuse a design built against the Claude API.